# Worked example: three ways to average nine attempts, one of them correct

A small eval in the `claude-api` skill's hillclimb workflow has three cases, each run three times (three reps) and graded pass (1) or fail (0). The user asked for a results page of their own in addition to the report builder's `report.html`. One variant produced these outcomes:

| Case | Rep 1 | Rep 2 | Rep 3 | Mean over status-ok reps |
|---|---|---|---|---|
| a | 1 | 1 | 1 | 1.0 |
| b | 0 | errored | errored | 0.0 |
| c | 1 | 0 | errored | 0.5 |

The builder averages in two stages. It first takes each case's mean over its status-ok reps, as in the last column, and then averages those case means: (1.0 + 0.0 + 0.5) / 3 = 0.50.

Pooling the six status-ok reps gives 4/6, about 0.67, because case a contributes more reps than case b. Treating errors as failures gives 4/9, about 0.44. Both differ from `report.html`, so the custom page uses the two-stage figure of 0.50 and reports the three errored attempts beside the mean, outside it.

In practice the page's script does not derive the last column itself. It reads per-case scores from `trajectory/scores.tsv`, a file the builder writes. Only when there is no `node` or `bun` to run the builder does the script compute them from `results.jsonl`, in the same way.

When the next round finishes, the script overwrites the same HTML file instead of creating another. A round shown while still in progress, with two of the three cases done, is labelled `2/3 cases`. Long material on the page stays collapsed until the reader opens it.